**Q: I run ad ops and do a review every week. A colleague told me the Bitmovin plugin for Claude has a skill built for that kind of request. True?**

Your colleague is right. The Bitmovin plugin includes `bitmovin-observability-ad-report`, which produces a snapshot-style ad operations report for a Bitmovin Analytics license. "Weekly ad review" is one of the requests that the skill is meant for. Others include an "ad ops report", an "ad health check", an "ad funnel" and a "VAST error breakdown". The skill is one of three observability skills in the plugin; the remaining two cover collector integration and root-cause analysis of video quality metrics.